**What's the simplest way to ship a plugin to people who don't even have git installed?**

Use an `archive` source in the marketplace entry. Claude Code downloads the plugin as a zip file over HTTPS, so the person installing it needs no `git` and no account with a git host. Network access to the URL is enough. Add a `sha256` pin to every archive entry too: with the pin in place, Claude Code refuses a download whose content has changed. To keep the catalog git-free as well, serve the marketplace as a hosted `marketplace.json` URL or from a shared directory, since neither needs `git` for the catalog itself.